"Deterministic, or with measured variance" is a check in the audit checklist of Anthropic's eval-audit-and-sweep skill. The test is to run the eval's grader, which scores a model output, two or three times on the same prediction/expected pair. A changing result means the eval has grader variance on top of model variance, which the checklist calls especially common with LLM judges (graders that are themselves language models). If the nondeterminism is intentional, its variance should be measured and reported separately.